**Replacing text that a memory store already holds**

If a stored memory contains a mistake, creating it again is the wrong way to fix it, because creation in a Claude Managed Agents memory store (beta, persistent across sessions) never replaces what exists. The correction must target the memory by its ID through the update endpoint, `POST /v1/memory_stores/{memory_store_id}/memories/{memory_id}`. With the Python SDK, where `mem` is the memory and `store` is its store, that looks like this:

```python
client.beta.memory_stores.memories.update(
    memory_id=mem.id,
    memory_store_id=store.id,
    content="CORRECTED: Always use 2-space indentation.",
)
```